A developer enables streaming on a Claude API call and finds that users still stare at an empty response area for several seconds. Streaming is not broken in this case. If the model thinks first, the answer text has not been written yet, so the stream may have nothing readable to deliver. What flows during that thinking phase is set separately, by the `display` field on the request's thinking configuration. Accepted values and defaults for each model are in the thinking documentation for Claude Platform.